A machine learning hobbyist has five separate install cells, each printing pages of logs, and a model name typed in several places. She wants her setup to pass review for the Claude Cookbooks. The cookbook-audit skill in the anthropics/claude-cookbooks repository has a checklist for prerequisites and setup, tied to Section 2 of `style_guide.md`.

The notebook should clearly list the required knowledge and the required tools, such as the Python version and API keys, and mention recommended background if applicable. Related installs belong in a single command, with `%%capture` on the pip install to suppress its output. The checklist asks for `dotenv.load_dotenv()` rather than `os.environ`. It also expects a `MODEL` constant defined at the top, which replaces her scattered model names with one definition.